A nightly script that rewrites menu descriptions for a food-delivery marketplace fires Claude API requests as fast as it can. Its owner wants the platform to throttle it, first by hand today and later from deployment code.

Workspace rate limits do this. A workspace is a separate section of an organization's API usage, and its rate limits restrict requests per minute, input tokens per minute, or output tokens per minute. In the Claude Console:

1. Open Rate limits at `platform.claude.com/spending/rate-limits`.
2. Select the script's workspace from the **Workspace** dropdown menu.
3. Click **Edit** next to a model.

For the automated version, the Rate Limits API sets workspace rate limits programmatically and reads the current limits of both the organization and its workspaces. A workspace value can't raise the organization's limit: the API stores a higher number but enforces the lower of the two.